Among the entry shapes that a `multiagent_20261001` roster accepts in Claude Managed Agents (beta), none describes an advisor. The roster, `subagents.predefined_agents`, is for agents that receive delegated tasks, whereas an advisor is something the agent consults partway through its own turn. That role is configured beside the roster, in the `advisor` member of the same block. On Amazon Bedrock, which takes only the `coordinator` type, advisor models are unavailable.